**Path prefixes** limits on a Google Cloud connection in Claude Tag's federated agent access don't carry over to a new connection. The field, in the **Edit connection** dialog, lists the REST paths that Claude needs on the connection's hosts, such as `/bigquery/v2/`. If an admin removes the Google Cloud identity and then connects it again, the new connection has no **Path prefixes** limits until the admin sets them again.